A superseded inventory CSV was uploaded to several claude.ai conversations at a bicycle parts wholesaler, where Claude ran code on it. The developer removed the upload through the Compliance API on Claude Enterprise and considers the job finished. One more step is left.

For a file uploaded to a chat with code execution on, the chat keeps a copy for running code. Delete file does not touch that copy. Removing it means deleting each chat that uses the file:

```bash
curl --fail-with-body -sS -X DELETE \
  "https://api.anthropic.com/v1/compliance/apps/chats/claude_chat_01H5CWunD7RpVJ5bHa8RCkja" \
  -H "x-api-key: $ANTHROPIC_COMPLIANCE_ACCESS_KEY" \
  -H "anthropic-version: 2026-10-21"
```

A response with `"type": "claude_chat_deleted"` confirms each one. The call needs a Compliance Access Key with `delete:compliance_user_data`. It is permanent, and it also deletes the chat's messages and any files attached to them, so the wholesaler should export useful analysis beforehand.